Instead of a verdict such as "GREEN — sign it," a non-lawyer is told to expect something like "here's what I found and here are the questions to ask before you sign." No feature is withheld from these users: drafting, tracking, research and review all stay available, with results presented as research for an attorney to look over. The explanation is meant to be given a single time, at setup, and left off later outputs. Those instructions to Claude are in the `cold-start-interview` skill of Anthropic's ai-governance-legal plugin, in the claude-for-legal repository.